**What proves the migration worked, so we can retire the old CA? First time doing this on a Claude Enterprise MCP tunnel, and the server certificate comes from us.**

A successful tool call through the tunnel is the proof. Wait until each install serves the certificate issued by the new certificate authority (CA), then test the tunnel with a tool call. A passing test is what clears you to retire the old CA. At that point, ask an Owner to revoke the CA with the old fingerprint, the one you recorded in the first step, under **Certificates** on the tunnel's page in claude.ai. Be careful about the timing: a revoked CA makes requests fail immediately on any install that still uses it, until an Owner adds it again or you replace it.